# Tags on local sessions in the Compliance API

The Compliance API gives Claude Enterprise organizations read-only access to local sessions, which are conversations that run on a user's machine. In organizations eligible for tags, a user can label a local Claude Code or Cowork session with values such as a cost code, provided the session isn't in a claude.ai project. The list, retrieve, and messages endpoints for local sessions all report these labels in a `tags` object, formatted the same way as the `tags` object on a chat:

```json
"tags": {
  "cost_code": "CC-4410"
}
```

A local session is captured as a series of Claude API calls, and its `tags` value comes from the latest call still retained. If a user edits a cost code and then leaves the session idle, the API keeps showing the earlier value until the session makes another call. The Activity Feed has no record of tag changes on local sessions. An integration that tracks tags therefore polls the local session list with `updated_at.gte` windows that overlap one another.

An empty object, `{}`, has several possible causes, including these:

- The most recent call carried no tags.
- The most recent call was made in a claude.ai project.
- The organization that owns the session isn't eligible for tags.
- The organization uses a customer-managed encryption key.

A failure to read tags looks different. When the tags of a single session can't be read, the entire request fails with a 503 error, and the client should retry it with backoff.